When a web join fails or times out in the Zoom Meeting SDK, letter case is one of the things to verify. The checklist in "Forum-Derived Top Questions (Meeting SDK)", a reference of the partner-built Zoom plugin for Claude, ends with a check on how the password parameter is written. In Web Client View, the CDN-based integration built on `ZoomMtg`, the correct form has an uppercase W in the middle: `passWord`.